The create-issue modal in the Canopy build plan is a 500px-wide overlay for adding an issue to Canopy, the JIRA-like app specified in Anthropic's archived repository anthropics/riv2025-long-horizon-coding-agent-demo. Its issue type dropdown lists Story, Bug, Task and Sub-task. The summary input is required and takes focus automatically, and the priority dropdown defaults to Medium. Among its actions is a "Create another" checkbox. Cmd+Enter submits the form, and validation errors are shown inline.